**Tagged bullet points as the shape of a merged legal summary**

A combined summary is easier to parse afterward if each section sits inside its own tags, gaps are labeled and no introduction precedes the content. Anthropic's meta-summarization example asks Claude for all three in the prompt that merges the chunk summaries. Information that the document does not explicitly state is to be written as "Not specified", and the line "Do not preamble." closes the instructions. To convey the layout of bullets nested within an XML header per section, the prompt includes one sample, the `<parties involved>` block:

```text
<parties involved>
- Sublessor: [Name]
// Add more details as needed
</parties involved>
```